A sailing-forecast narrator on the Claude API turns weather data into plain-language briefings. Its developer has been judging eval results by a rule of thumb: ignore any difference under a few points. She would like a threshold with a calculation behind it.

That threshold is the noise floor. It comes from the baseline run at the rep count actually used, where a rep is one repeated run of a case. It is defined as the half-width of the paired-difference 95% confidence interval on the target metric at the current n × R, meaning cases times reps. For a pass-rate there is a rough shortcut:

```
1/sqrt(n·R)
```

As reference points, 25 cases × 2 reps gives about ±14 points and 100 × 2 gives about ±7. She then compares the result with her headroom (ceiling minus baseline) and the smallest improvement she would ship on.